# Internal policy template: handling Anthropic's EFS eligibility list

This template is for a platform that resells or serves Claude and offers its customers Enterprise Frontier Safeguards (EFS). It covers the eligibility list, which Anthropic provides so the platform can check which customers qualify.

**1. Obtaining the list.** Access opens after Anthropic approves the platform and the platform accepts the EFS terms. We fetch each version one time, using the requests that also serve zero data retention (ZDR), and we save that version's ID.

**2. Permitted use.** Our Agreement with Anthropic makes the list confidential. Its only use is checking eligibility. Staff inside our organization see it only if that work requires it.

**3. Where matching happens.** Comparisons run on our own systems. We may run the matching script that our Anthropic account team supplies, or implement the rules from its instructions in our own tooling. In both cases, the check sends Anthropic no customer list and no customer names.

**4. Order of checks.** If Anthropic has approved criteria for us in writing, we apply those first and consult the list afterward.

**5. Outcomes for a customer with a direct agreement with us.** A match makes the customer eligible, and the customer has nothing to complete with Anthropic. When there is no match, we take the case to our account team.

**6. Records.** Marking a customer's user profile as eligible is a statement to Anthropic. It says that we established eligibility in the way the EFS terms require and that the required records are in our hands. Anthropic might audit them, so nobody marks a profile before both statements are true.